**Advanced Group Mappings and legacy Enterprise seat types**

Advanced Group Mappings can be used with JIT or SCIM provisioning to provision users directly to a specific seat type on legacy Claude Enterprise plans that have Chat and Chat + Claude Code seats. The Chat seat includes Claude on web, desktop, and mobile apps, while Chat + Claude Code includes all of that plus Claude Code access. By default, JIT or SCIM assigns each added user the highest-available seat type, and Advanced Group Mappings lets the organization target a particular one at provisioning time.